**Our Primary Owner has never touched MCP tunnels, and she sees several connect tokens listed. What do I tell her so that she revokes the correct one? (Claude Enterprise)**

Have her open the tunnel's page from **Organization settings > Tunnels** in claude.ai. She finds the old token by its partial **Token** value, opens that token's three-dot menu, and selects **Revoke**.

Tell her when to do it, too. She should wait until you confirm that no install of the tunnel stack uses the old token, since revoking a token disconnects any install that still has it.

If the page shows a **Beta** badge or **Beta token**, or has no **Connect tokens** section, it is a research preview tunnel, and you should first read "Upgrading from research preview".